A bookkeeper who codes as a hobby is connecting a sample AI mail client to her Gmail inbox. In the settings file she has typed the same password that she uses every morning to sign in to Google.

That is the wrong credential for Anthropic's Email Agent Demo, the local email client powered by Claude and the Claude Code SDK. To connect over IMAP, Gmail requires an App Password, a 16-character password generated in the Google account, instead of the regular one. It goes into the `EMAIL_PASSWORD` variable of the demo's `.env` file:

```env
EMAIL_PASSWORD=your-16-char-app-password  # NOT your regular password!
```

She should remove her everyday password and generate an App Password at myaccount.google.com/apppasswords, which requires 2-Factor Authentication to be enabled first. The demo keeps this value in plain text, so it should run only on her personal machine.